**Telling blocked developers where to go**

Grace runs the internal help desk at an insurance firm and keeps fielding the same ticket: "I'm cut off, who do I ask?" She has been pasting a request-form link by hand.

The Claude apps gateway can include that link in its spend-limit message. If `admin.blocked_message` is set, the gateway appends it, as in:

```text
spend limit reached · resets Dec 1 · request an increase at https://go.example.com/claude-limits
```

For a cap above `"0"`, the message gives the UTC date that cap resets. A `"0"` cap, which a reset doesn't lift, produces a message with no date. When a developer exceeds several caps at once, the message describes the one that resets last. This date wording applies from v2.1.319 on the gateway server; earlier versions phrased the message differently.